Lucía, a junior developer on a language-school scheduling app, has her Zoom connection working and is saving each teacher's tokens as plain text columns. She asks whether that is acceptable.

It is not, according to the guide "Building a SaaS App with Zoom OAuth Integration" in the partner-built Zoom plugin for Claude, found in Anthropic's knowledge-work-plugins repository. The guide says: "MUST encrypt tokens at rest". Its example function uses the Node.js `crypto` module:

```javascript
const crypto = require('crypto');

function encrypt(text) {
  const cipher = crypto.createCipher('aes-256-cbc', process.env.CIPHER_KEY);
  return cipher.update(text, 'utf8', 'hex') + cipher.final('hex');
}
```

The cipher is `aes-256-cbc`, the key is read from the environment variable `process.env.CIPHER_KEY`, and the output is hex. In the guide, both the access token and the refresh token pass through `encrypt` before being written to the database. It points to `oauth/examples/user-oauth-mysql.md#token-encryption` for more.